A founder is weighing a second product and is unsure whether the technology behind the first one justifies the risk. LaunchNotes faced a similar choice, as told in Anthropic's case study. The company first used Claude in its core product announcements platform. After seeing the impact there, it chose Claude for Graph, its developer productivity solution for engineering teams. CEO Tyler Davis said, "Without Claude, we might not have felt confident enough to take the bet on Graph." His reason was familiarity: "Having a platform our engineering team was familiar with made all the difference." Davis also described the business effect, saying, "Claude has literally enabled us, as a business, to attack an entirely new market opportunity."